**Getting instructions for a cloud connection from Claude itself**

While Claude is setting up folders to hold context about someone's work, that person may decide the files belong with a third-party cloud provider and may not know how to link the two. The way forward is to ask Claude, in the chat, for a step-by-step guide to making the connection. Once linked, the storage serves as a connected third-party cloud drive, which is one of the three forms that a folder of context files for Claude can take.